**Enterprise Grid: handling an empty `page.data` in a provisioning script**

*Q: We're on Slack Enterprise Grid. My script lists Claude Tag channels by Slack workspace and channel ID, and I want it to set up anything that comes back empty. Any catch?*

There is one, and it is specific to Grid. The general rule in the Claude Tag API (beta, Claude Enterprise organizations only) matches your plan: when listing channels by Slack's IDs returns an empty list, you set up the channel, which gives it an `slch_` ID, the identifier that settings updates need.

In a Slack Enterprise Grid, add a step in between. First look for the channel under the Grid's ID. Set it up only if that lookup also finds nothing. Outside a Grid, an empty list leads directly to setup.